`SDKInformationalMessage`, the text banner with `subtype: "informational"` in the TypeScript Agent SDK, can deliver a hook's `systemMessage` on Claude Code v2.1.227 or later. In that case every line begins with the name of the hook, for example `PostToolUse:Bash says:`. The SDK version tracks the Claude Code version it bundles, so this behavior needs an SDK release with the same patch number (227) or a later one.